**Q: I keep hearing about Runway but I'm fuzzy on what it is. How big is it, and what do people make with it?**

Runway is a company that builds foundational AI for how the world creates, with products aimed at creative teams, developers and robotics. Anthropic's case study on Runway gives the scale: more than 70M people and 95% of the Fortune 100 use it to make video, images and audio. Those users draw on more than 80 generative media models, a set that includes Runway's own. They can reach the models in the Runway app or through Runway's API and MCP.